A property-management assistant has a tool for checking which repair technicians are free. Its Python loop makes one request, shows whatever came back, and marks the tenant's ticket as answered. Some tickets close although the technician schedule was never consulted.

The loop ignores `stop_reason`, the field in a Claude API response that explains why the model stopped generating. Two of its values mean that the work is still in progress:

- `"tool_use"`: Claude wants to call a tool. The application executes the tool and continues the conversation.
- `"pause_turn"`: the model paused and can be resumed, which applies to agentic flows.

The assistant should read `response.stop_reason` after every request. It runs the schedule lookup and continues on `"tool_use"`, and it resumes on `"pause_turn"`. The value showing that Claude finished its response naturally is `"end_turn"`.